A home-brewing calculator shows the final recipe to the customer and sends Claude's reasoning to a developer console. The first version tried to split one long string at a marker phrase. No string splitting is needed, because the Claude API returns the two as different blocks in `response.content`.

In the TypeScript SDK, `response.content` is an array of content blocks forming a discriminated union, so code checks `block.type` before reading a field. Reasoning arrives in `thinking` blocks under `block.thinking`, and the answer arrives in `text` blocks under `block.text`:

```typescript
for (const block of response.content) {
  if (block.type === "thinking") {
    console.log(block.thinking);
  } else if (block.type === "text") {
    console.log(block.text);
  }
}
```

On Fable 5/5.1/5.2, Mythos 5/5.1/5.2, Opus 4.7+ and Sonnet 5+, the first branch prints empty text unless the request sent `thinking: { type: "adaptive", display: "summarized" }`.